New Claude Code users who reached the theme choice during first-run setup saw a different preselection starting with version 2.1.326 (November 16, 2026). Earlier versions had Dark mode selected in advance. The release replaced it with the theme that matches the terminal, which is labeled "Auto (match terminal)" in the setup.